# Maintaining the Claude Tag Snowflake Credential: Questions and Answers

**What kind of credential does the connector hold?**

It holds a Snowflake programmatic access token, generated for the dedicated Snowflake user that was created for the agent. This token is how the Claude Tag Snowflake connector authenticates.

**Can an admin switch to a key pair instead?**

No. The connector doesn't support key-pair authentication.

**How long does a token last?**

By default, Snowflake's programmatic access tokens expire after 15 days. An admin should therefore plan credential rotation as part of running the connector.

**Where is a token generated?**

Tokens come from Snowsight, which is Snowflake's web interface. The path is **Governance & security**, then **Users & roles**, and the token is generated for the agent's dedicated user.

**At what point is the token applied?**

The Agent Proxy injects the credential at the network boundary. That injection happens outside the sandbox.

**How is the allowed Snowflake host changed after setup?**

The admin returns to **Organization settings > Claude Tag > Claude's connectors** and clicks **Snowflake**. The **Access from** table has a row for the credential, and that row's menu offers **Edit**. After changing the host in the **Edit connection** dialog, the admin clicks **Save**.

**Why doesn't that dialog show an Allowed websites field?**

The label differs between screens. The setting called **Allowed websites** on the original connect form is labeled **Allowed hosts** in the **Edit connection** dialog.